**What are all these delete markers under `slab/` and `media/`?** *Nobody on my team deleted anything. We use EFS on Claude Platform with our own S3 bucket.*

They're the normal trace of Anthropic's deletions. On Claude Platform, Enterprise Frontier Safeguards (EFS, in beta) has Anthropic delete objects under `slab/` and `media/` through the maintenance role, one of your bucket's IAM roles. Your Amazon S3 bucket keeps versions, so a delete by that role only adds a delete marker and leaves the old version in place. The bucket's lifecycle rules finish the job in two steps: they permanently delete the old version at least 3 days later, and then they remove the marker.